An estimator pricing a customer job sent one operation out for vendor pricing, and he wonders how the winning number will reach his cost sheet. In the claude-for-manufacturing plugin (anthropics/claude-plugins-official), the supplier-bid contract traces that route through two skills.

The `supplier-quote-request` skill emits at two points: at step 11, when a returned bid is ingested, and at step 13, when the buyer states a decision. Between them, at step 12, the same skill consumes the contract's records for the comparison.

The second consumer is `quote-build`. At the cost buildup, the awarded bid becomes a sourced outside-processing line, which is how the estimator's number arrives.

The contract serves chain 5, one of the plugin's numbered chains of skill handoffs, and also any sourcing event that a quote started. The estimator's request falls under that second case.